The Filevine API Connector's tool list in the Claude marketplace opens with three delete tools: `delete_Collections_TaskflowButtons`, `delete_Projects_Forms_TaskflowButtons` and `delete_fv_app_tasks`. Two of them name Taskflow buttons and the third names tasks. Directly after them come two retrieval tools for Taskflow buttons, `get_Projects_Collections_TaskflowButtons` and `get_Projects_Forms_TaskflowButtons`, which use the `get_` prefix found on the remaining listed tools.